The runner returned by `client.Beta.Sessions.Events.NewToolRunner` in the Anthropic Go SDK executes custom tool calls for a Claude Managed Agents session and sends back their results. It comes with a version warning: an older runner can run a call that was denied. Because the runner is meant to execute only allowed calls, use it with the latest SDK release. The Go module that contains it is installed with this command:

```bash
go get github.com/anthropics/anthropic-sdk-go/v2
```